**How long should the worker's MCP session live?**

*Per call, per agent session, or longer? I'm using Python.*

It should live as long as the worker does. A self-hosted worker serving wrapped MCP tools in Claude Managed Agents (beta) connects to the MCP server once at startup and keeps that one session open. Open it in an `async with` block that encloses the worker's run:

```python
async with (
    streamable_http_client(MCP_SERVER_URL) as (read, write, _),
    ClientSession(
        read, write, read_timeout_seconds=timedelta(seconds=60)
    ) as mcp_session,
    AsyncAnthropic(auth_token=environment_key) as client,
):
    await mcp_session.initialize()
    # list the tools and run the worker here
```

`streamable_http_client` comes from `mcp.client.streamable_http` and needs `mcp` 1.24 or later, `ClientSession` comes from `mcp`, and `timedelta` from `datetime`. The 60-second read timeout turns a hung tool call into an error result instead of a stalled call.